**Writing a Python wrapper around Claude Tag Bundle plugins. How many methods do I need to cover?**

Two: get and update. A Bundle gives Claude tools in Slack, and the Bundle plugins endpoints of the Claude Tag API (beta, Claude Enterprise only) read or replace its plugin list. The Python SDK exposes them as `client.beta.organization.claude_tag.bundles.plugins.retrieve` and `client.beta.organization.claude_tag.bundles.plugins.update`. Both take the Bundle's `capp_` ID:

```python
client = anthropic.Anthropic()

current = client.beta.organization.claude_tag.bundles.plugins.retrieve(
    "capp_011CZkZjLP1cWxj5EtMmdgbq"
)

result = client.beta.organization.claude_tag.bundles.plugins.update(
    "capp_011CZkZjLP1cWxj5EtMmdgbq",
    plugin_ids=[*current.plugin_ids, "plugin_01Mr2wP7sU3aJ8vX5cY6nS9t"],
)
```

Reading needs `read:claude_tag`, and updating needs `write:claude_tag`. An update removes every plugin you leave out, including one added in claude.ai after your read, so build the list from a fresh read. Uploading a plugin or changing its contents belongs to the Plugins API.